A freelance data engineer works in Warp all day. Midway through a script, she forgets a parameter name for Anthropic's API, opens a browser tab, and ten minutes later has lost her train of thought. The same thing happens whenever caching comes up.

Warp has the claude-api skill built in, and this interruption is the problem Warp pointed to. The skill gives Claude the details needed to write Claude API code. Warp said: "Developers shouldn't have to leave Warp to look up Claude API parameters or caching rules. With the Claude API skill built in, that knowledge is already there, so engineers stay in flow and ship faster." For her, that means asking Claude inside Warp instead of searching elsewhere.